Either of two IDs can be sent to the beta project tag endpoints for some claude.ai projects: one for an archived classic project, and one for a separate project in the new projects experience that was created from it. When a classic project turns out to be archived, consider that it may have such a counterpart with a different ID. The event that archives the first project and creates the second is an upgrade.